**Q: If I tell Claude I'm meeting the prospect's CFO, the S&P Global sales tear sheet should give me openers for the CFO only. Have I got that right?**

You have. Under the Sales/BD template of the S&P Global plugin's tear-sheet skill, when the user specifies whom they are meeting, Claude is to generate conversation starters, the suggested opening questions, for that persona only. The template also tells Claude to tag each starter with a suggested persona, such as (CTO), (CFO), (CDO), (Head of Data), (VP Engineering) or (Head of Procurement). Its reasoning is that a rep meeting a CTO needs a different opener than a rep meeting a CFO.